When skill recommendations feel off, the practice profile is usually what needs fixing, according to Anthropic's legal-builder-hub plugin. Widening that profile with an industry or a second practice type is among the most common later changes, along with adding or dropping watched registries and switching the update preference between notify and manual. This guidance appears in the closing message of the plugin's `cold-start-interview` skill, in the anthropics/claude-for-legal repository.